Organization-wide coverage from attaching a customer-managed encryption key (CMEK) has two limits. Content in claude.ai stays outside Access Transparency, which logs human access by Anthropic personnel. Other organizations under the same parent organization don't get the feature from that key, a limit that holds in all cases. This whole-organization result also requires that no earlier case fits, namely offering Enterprise Frontier Safeguards to customers or using Claude Platform, Claude Platform on AWS, or Claude Models on Google Cloud (Anthropic managed). It is the Claude Enterprise case.